**Worked example: a renewal passing through the Canto Risk Bot**

Canto, founded in 1990 and backed by JMI Equity, sells digital asset management software that thousands of organizations use to organize, find, and share brand content. It has about 260 employees. One of its internal agents, the Canto Risk Bot, uses Claude to assess churn risk, the chance that a customer will leave. Consider a customer with a renewal coming up, and follow the steps CEO Wain Kellum described in Anthropic's customer story.

*Step 1: gather signals.* The bot pulls together signals like product usage, support tickets, customer calls, and external intent data.

*Step 2: score.* Those signals become an AI-scored churn risk assessment on the renewal opportunity in Salesforce.

*Step 3: confirm.* The account manager reviews the assessment. When the manager confirms the risk, a tailored mitigation plan kicks off, with owners and escalations.

*Step 4: learn.* The manager's feedback trains the bot, and this continues until the bot is accurate enough to automate the confirmation.

*The precondition.* Kellum's warning about agents in general is that they "can't operate reliably on data that disagrees with itself." At Canto, what counted as a "product" in Salesforce differed from its meaning in the finance system, and differed again in the support systems, largely because each vendor uses its own taxonomy. Canto reconciled that conflicting data so agents could operate reliably. In Kellum's view most AI roadmaps underestimate this work, and companies should plan for it explicitly.

*The wider picture.* The Risk Bot is one agent among several. According to the story, Canto runs agents on go-to-market motions, support tickets, code review, QA, and manual finance work, adding 5 points of cash EBITDA in 2026.